# Early failures and late failures in Claude Managed Agents vaults

A vault in Claude Managed Agents stores the credentials that an agent uses during a session. Mistakes with vaults come to light at two different moments, and knowing which moment applies tells you where to look.

**Caught when the request is sent**

- *A duplicate key.* Each credential has a key: `mcp_server_url` for an MCP credential, `secret_name` for an environment-variable credential. If another active credential in the same vault already holds that key, the create request returns 409.
- *A late vault attachment.* `vault_ids` is accepted when a session is created. Session update does not support the field yet, and an update request that sets it is rejected. The set of vaults therefore has to be settled before the session exists.

**Caught only while the session runs**

- *A bad secret.* The vault keeps whatever value you submit and does not validate it. A truncated token or a key pasted from the wrong account is stored as given. The first sign of trouble is an authentication or downstream error during the session. That error is emitted, but it does not stop the session, so an application that waits for the session to halt will miss it.

**How the repair depends on the field**

A wrong secret value is easy to correct, because secret values can be updated on the existing credential, as can `display_name`. A typo in `mcp_server_url`, `secret_name`, `token_endpoint` or `client_id` takes more work. Those four fields are immutable, so the credential must be archived and a new one created with the correct value.